**Claude Code v2.1.341 and subagent checks on Amazon Bedrock**

Claude Code v2.1.341 is the minimum version for auto mode checks on subagents that run on Haiku 4.5 or Opus 4.5 through Amazon Bedrock. In auto mode, these checks have Amazon Bedrock review Claude's actions before they run. The version number doesn't help with Sonnet 4.5, Opus 4.1, or older models, because Claude Code doesn't request checks for subagents on those.